**Choosing between extended and adaptive thinking by Claude model**

Claude Platform has two ways to let a model think before it answers. Extended thinking uses the thinking type `"enabled"` and a fixed budget in `budget_tokens`. It is a deprecated setting for earlier models, meant for cases where adaptive thinking isn't available. The migration path for requests that set `budget_tokens` is adaptive thinking together with effort. The model you call determines which route is open.

*Claude Mythos Preview, Claude Opus 4.6, Claude Sonnet 4.6.* All three support extended thinking, adaptive thinking, and effort. On Claude Opus 4.6 and Claude Sonnet 4.6, extended thinking is marked deprecated. Because adaptive thinking is available on these models, code that still sends `budget_tokens` is a candidate for migration.

*Claude Opus 4.5.* Adaptive thinking isn't supported, so extended thinking is the way to get thinking. Effort works here, together with the budget.

*Claude Haiku 4.5.* This model offers extended thinking and supports neither adaptive thinking nor effort.

*Claude Sonnet 4.5, Claude Opus 4.1, Claude Opus 4, Claude Sonnet 4.* On platforms that still serve them, these have only extended thinking.

*Other models in the list of thinking types by model.* Apart from Claude Mythos Preview, Claude Opus 4.6, Claude Sonnet 4.6, Claude Opus 4.5, and Claude Haiku 4.5, the models on that list answer `"enabled"` with a 400 error. On a model that rejects `"enabled"`, adaptive thinking interleaves, meaning it thinks between tool calls, without any beta. Sending the `interleaved-thinking-2025-05-14` beta to such a model does nothing.